Since a message thread on the Claude API works by removing repeated uploads of conversation history, its timing has to include the upload. Two setup mistakes leave it out. One is a clock that starts only after the request has been sent. The other is a test connection that differs from the uplink production uses. Starting the clock before sending and measuring over production's uplink keeps the removed time visible.